`resources/list` is the Model Context Protocol (MCP) request that every server declaring the `resources` capability MUST answer, according to the 2026-07-28 specification. The response holds the set of resources currently available to the requesting client. That set MAY be empty and MAY change over time. It MUST NOT vary per connection or as a side effect of other requests on the connection, although it MAY vary by the authorization presented on the request.